NVIDIA OpenShell, NVIDIA's open source secure runtime for AI agents, supports a workflow that Anthropic suggested on September 28, 2026. Teams can start with narrow permissions, review OpenShell's log of allowed and blocked decisions, and use Claude to tighten the rules toward the least access a task needs. OpenShell's policy prover then uses mathematical proof to confirm what the agent can reach under the rules the team wrote.